A diagram request is a follow-up step in the privacy policy exercise of AI Fluency for Scientists (beta) on Claude Academy. After Claude has read a privacy policy in a claude.ai chat, the user stays in that same chat and asks for a picture of where their material goes:

```
Make me a diagram of what happens to something I upload, according to this document.
```

The words "this document" refer to the policy that Claude read earlier in the conversation.